`openshell/` is the claude-quickstarts self-hosted sandbox demo in which Managed Agents sessions run inside NVIDIA OpenShell sandboxes. Its `on-work.sh`, the script called for each claimed session, runs `ant beta:worker run` in a sandbox confined by `policy.yaml` and pipes the per-session token to it over stdin. Each sandbox belongs to one session: `on-work.sh` stops it when the worker exits and restarts it for that session's next message. The first log line has this form, with `(restarting)` replacing `(creating)` for later messages:

```
[on-work] session=sesn_... work=sesn_... sandbox=shs-... (creating)
```